**If I choose Tunnel OAuth configuration in Claude Enterprise, do I still have to route the identity provider through the MCP tunnel? What URL does it get?**

You do. Tunnel OAuth configuration (URLs held in a connector setting) and split metadata (URLs published in the metadata documents) both depend on a tunnel route to the authorization server.

The tunnel hostname combines the route's name with the tunnel domain shown on the tunnel's page in claude.ai. A route named `auth` gives a URL such as:

```
https://auth.abc123.tunnel.anthropic.com
```

That URL carries no port. You also don't add a connector for this route. Once the route is in place, complete only the method you picked.